**`OTEL_RESOURCE_ATTRIBUTES` in a Claude apps gateway managed policy**

`OTEL_RESOURCE_ATTRIBUTES` is an environment variable that carries OpenTelemetry resource attributes. The Claude apps gateway pushes it to clients when labels are defined in `telemetry.resource_attributes`. An administrator can also set it in the `env` block of a managed policy, which is a set of managed settings that the gateway applies by identity provider group. In that case, Claude Code terminal sessions matched by the policy receive the policy's value in place of the gateway-wide labels.